**How custom connectors in Claude authenticate**

A custom connector links Claude to a remote MCP server, an internet-hosted server that uses the Model Context Protocol to give Claude tools and data. Custom connectors are available on Claude, Cowork, and Claude Desktop for Free, Pro, Max, Ultra, Team, and Enterprise plans, and Free users are limited to one.

The typical sign-in is OAuth. The user signs in to the application and grants specific permissions, and Claude acts on their behalf without seeing the password. The permission list deserves a careful read. Claude asks for whatever permissions the server advertises, so the request can cover more than the tools the user plans to use. The server can narrow that list. The user should limit the scopes when possible and deny access if the request seems unnecessary.

OAuth is not the only method. Some connectors rely on an API key or another fixed credential, either in place of OAuth or alongside it. These values are stored encrypted, as other connector credentials are.

A fixed credential has a particular consequence on Team and Enterprise plans: every person who uses the connector reaches the service with that one credential. The key should therefore be limited to what members should be able to access.

Granted permissions can be withdrawn at any time, and there are two places to do it. One is Claude's settings, where the user disconnects the connector. The other is the security settings of the third-party service itself.